Version 0.2.0 of the Anthropic C# SDK, released on 2025-11-05, made the SDK's models immutable, so that their values could not be changed after creation. This was marked as a breaking change. The release also added support for request timeouts, a response validation option and support for option modification. On the API side, it added the ability to clear thinking in context management.